**Using the Synapse.org connector from Claude Code**

*I do most of my analysis in Claude Code. I assumed I'd need to configure Synapse from scratch there. How does the setup go?*

Start in Claude rather than in Claude Code. Connect Synapse.org in Claude first; for an individual user, that means opening it in the connectors directory, connecting it and authenticating with your Synapse.org account. Then sign in to Claude Code with the same Claude account. If you are signed in with a different one, switch accounts with:

```
/login
```

Restart Claude Code once you are on the right account. You can then run `/mcp` and look for the Synapse.org connector in the claude.ai section of the list.